Long inputs and streamed tool calls do not force a Claude API organization out of its data handling arrangement. Whether the organization has HIPAA readiness, legacy zero data retention (Legacy ZDR) or Enterprise Frontier Safeguards ZDR (EFS ZDR, currently in beta), two `/v1/messages` features that serve these needs are rated "Yes" in both the ZDR column and the HIPAA column of Anthropic's feature eligibility table. They are fine-grained tool streaming and the 1M token context window.